# Code review: a Windows hook that blocks Opus 4.6 in Claude Code

The change adds a `PreModelSwitch` hook, which runs before Claude Code (v2.1.251 or later) applies a requested model switch.

```json
{
  "hooks": {
    "PreModelSwitch": [
      {
        "matcher": "claude-opus-4-6",
        "hooks": [
          {
            "type": "command",
            "command": "powershell.exe",
            "args": [
              "-NoProfile",
              "-ExecutionPolicy",
              "Bypass",
              "-File",
              "${CLAUDE_PROJECT_DIR}/.claude/hooks/block-opus-46.ps1"
            ]
          }
        ]
      }
    ]
  }
}
```

The script at `.claude/hooks/block-opus-46.ps1`:

```powershell
# Exit 2 if PowerShell can't read the input.
$hookInput = $null
try { $hookInput = [Console]::In.ReadToEnd() | ConvertFrom-Json -ErrorAction Stop } catch {}
if ($null -eq $hookInput) {
  [Console]::Error.WriteLine("Blocked: can't read hook input")
  exit 2
}

if ($hookInput.to_model -match 'opus-4-6') {
  [Console]::Error.WriteLine('Opus 4.6 is retired for this project. Use a newer model.')
  exit 2
}
exit 0
```

**Matcher: approved.** One reviewer asked for dated and Amazon Bedrock IDs to be added. They are unnecessary. Claude Code tests the matcher against the target's canonical name and ignores a `[1m]` suffix. Aliases, dated IDs and provider-specific IDs match the canonical name they resolve to, just as `claude-opus-5` covers all spellings of Opus 5.

**Unreadable input: approved.** If parsing fails, `$hookInput` stays `$null`, and the script writes to stderr and exits 2, the code that refuses the switch.

**`to_model` check: keep it.** When Claude Code can't work out a canonical name, as with a custom ID known only to an LLM gateway, every PreModelSwitch hook runs regardless of matcher. The `-match` test lets unrelated models fall through to `exit 0`.

**Before merging:** start a session on another model and run `/model claude-opus-4-6`. The current model should remain, and Claude Code should report that a PreModelSwitch hook blocked the switch, with the "Opus 4.6 is retired" message as the reason.